Zero data retention (ZDR) eligibility extends to the Claude API's OpenTelemetry export, although restrictions apply to Covered Models. A span takes its ZDR eligibility from the feature that produced it. HIPAA organizations can export metadata. Spans created by an SDK follow a separate path, going directly from your environment to your exporter. Once data is delivered, the service you chose holds it outside Anthropic, under that service's retention and access controls.